EFS (Enterprise Frontier Safeguards) for customer traffic is in beta on select models, and its main setup steps target Claude Platform. Other platforms differ:

- Amazon Bedrock has its own steps.
- Claude Models on Google Cloud (Google managed) has its own steps as well.
- Claude Models on Google Cloud (Anthropic managed) and Claude Platform on AWS use the setup for other platforms.
- On any remaining platform where EFS can be offered, contact your cloud provider's account team.